An ERP administrator is told that dozens of records failed to match between two systems. The total alone gives her nothing to fix: she cannot tell whether the cause is a typo, a suffix or a missing order.

The Claude for Manufacturing artifact style guide addresses this in its table rules. Skills in the plugin are told: "Always show example rows, never only counts." The amount asked for is two or three real rows per finding. The guide's reasoning is that a count tells someone a problem exists, while an example row tells them what it is.

On a report built to the guide, the administrator should therefore find the count together with two or three actual records. The guide repeats the rule among its prohibitions: "Do not render a count without an example row."